`client.beta.organization.claude_tag.bundles.credentials` is the beta resource in the Anthropic Python SDK for the credentials of a Claude Tag bundle. It has five methods: `create`, `retrieve`, `update`, `list` and `delete`. The first of these, `create(bundle_id, **params)`, issues POST /v1/organizations/claude_tag/bundles/{bundle_id}/credentials, and its return type is `BetaClaudeTagBundleCredential`. Below, `client` is an SDK client, `bundle_id` identifies the bundle that receives the credential, and `params` carries the request parameters.

```python
credential = client.beta.organization.claude_tag.bundles.credentials.create(
    bundle_id, **params
)
```